**Our startup script still sends a `max_tokens: 1` request to prime the prompt cache and throws away the reply. Is that still how it's done?**

On the Claude API, `max_tokens: 0` replaces that older workaround. Send it at startup or on an interval. The API runs prefill (processing the input prompt), writes the cache at your `cache_control` breakpoint, and returns immediately, so the first real request avoids cache-miss latency. There is no one-token reply to discard, and zero output tokens are billed. The cache write itself is charged as usual and shows up in `cache_creation_input_tokens`.

Check your other parameters before switching. `max_tokens: 0` returns an `invalid_request_error` when combined with `stream: true`, `thinking.type: "enabled"`, `output_config.format`, a `tool_choice` of `{"type":"tool"}` or `{"type":"any"}`, or when sent inside a Message Batches request.